**Q: Claude asked for two tools in one reply. Do I send each result back as its own message?**

No. When Claude Sonnet 5.5 uses extended thinking with tools through the Anthropic Python SDK, all results for one assistant turn go back together in a single user message. Each result is a `tool_result` block, which holds a tool's output and the ID of the call it answers. First append the assistant turn exactly as received, including its thinking blocks. Next append one user turn that contains the full list of results, and only then send the follow-up request.

```python
full_conversation.append({"role": "assistant", "content": response.content})

tool_results = []
for tool_use_block in tool_use_blocks:  # every tool_use block in the turn
    tool_result = weather(tool_use_block.input["location"])  # or whichever tool it names
    tool_results.append({
        "type": "tool_result",
        "tool_use_id": tool_use_block.id,
        "content": json.dumps(tool_result),
    })

full_conversation.append({"role": "user", "content": tool_results})
```